A data engineer wants Claude Tag sessions to stop acting as a colleague who has moved teams and to act as the Google Cloud service account instead. She drafts an update that sets only `subject` to null, since omitted fields stay unchanged for this credential type. The draft is missing one thing. In the Claude API's beta Update Bundle Credential endpoint, a `gcp_service_account_key` credential requires `key`, the JSON key file of the Google Cloud service account, when the update changes another field of `auth` or lets the credential match requests that it did not match before.

```json
{
  "auth": {
    "type": "gcp_service_account_key",
    "key": "<JSON key file contents>",
    "subject": null
  }
}
```

The `key` is never returned, so she takes the file from her own copy. The body goes to `POST /v1/organizations/claude_tag/bundles/{bundle_id}/credentials/{credential_id}`.